Hourly, nightly and weekly are the cadences Anthropic lists for having Claude Code carry out a prompt on a recurring timetable. The user supplies the prompt and the cadence, and the result is called a scheduled routine. People who were already using `/schedule` in the CLI were told in the April 14, 2026 announcement of Claude Code routines that those tasks were now scheduled routines.